Consider a team that sends some requests to the Claude API directly and others through Claude Platform on AWS. After it restricts its organization to trusted IP ranges, the address check protects covered Claude API endpoints such as Messages, but not the requests made through Claude Platform on AWS. The same gap exists for Claude in Amazon Bedrock, Claude in Microsoft Foundry, and Claude Models on Google Cloud. None of the four falls within the scope of the Claude Platform IP allowlist (beta).